Emergent's decision to give Claude full access to virtual machines lengthened the workflows its projects could finish, according to Anthropic's case study: 100+ steps, compared with 10-15 steps previously. The study, which names no model version, says Emergent's agents built full-stack applications with separate frontend and backend architectures and handled complex features like WebSockets, real-time updates and payment processing. The agents also recovered from errors automatically by fixing their own mistakes.